**`client.organization.rbacGroups.members` (Anthropic TypeScript SDK)**

This resource manages the members of an RBAC (role-based access control) group. `list` calls GET /v1/organizations/rbac_groups/{rbac_group_id}/members and returns `RBACGroupMembersPageCursor`. `add` POSTs to the same path and returns `RBACGroupMember`. Those two take the group ID first. `remove` takes the user ID first instead, calls DELETE /v1/organizations/rbac_groups/{rbac_group_id}/members/{user_id} and returns `DeletedRBACGroupMember`.

```ts
client.organization.rbacGroups.members.list(rbacGroupID, { ...params })
client.organization.rbacGroups.members.add(rbacGroupID, { ...params })
client.organization.rbacGroups.members.remove(userID, { ...params })
```